Sending the wrong kind of credential to the Compliance API costs nothing in rate-limit quota, because authentication failures are turned away ahead of the rate limiter. That holds when the key is absent, when it is unrecognized, and when a developer supplies a Claude API key by mistake. To get through, the request has to carry one of the two accepted key types: an Admin API key or a Compliance Access Key.